**Dropping the token arithmetic from a document-expansion job**

*Our pipeline feeds Claude inputs of unpredictable length, and someone wrote a fragile function that subtracts input size from the context window to set `max_tokens`. Can I delete it?*

You can. On the Claude Messages API, send a large `max_tokens` and let the response tell you what happened. If `stop_reason` is `model_context_window_exceeded`, the output filled the model's context window, so you received the maximum possible tokens for that input size.

```python
response = client.beta.messages.create(
    model="claude-opus-5-6",
    messages=[{"role": "user", "content": prompt}],
    max_tokens=20000,
)
if response.stop_reason == "model_context_window_exceeded":
    print(f"Generated {response.usage.output_tokens} tokens (context limit reached)")
```

Treat that response as truncated. In the Python SDK, values above about 21k need streaming. Requests that enable Resumable Messages (beta) follow that feature's steps for this stop reason instead.